# Decision Guide: What Claude Flags and What the Accountant Decides

Anthropic's small-business plugin, found in the anthropics/knowledge-work-plugins repository on GitHub, includes a skill named tax-season-organizer. The plugin's README says it assists with small business workflows but provides no financial, tax, legal or HR advice; outputs are to be reviewed by the owner and, where appropriate, a qualified professional. The skill's gotchas.md file, a list of "Good / Bad Patterns" for estimates and 1099 work, shows where Claude's part ends.

**If a vendor received USD 600 or more but lacks the QuickBooks "1099 eligible" tag,** include the vendor anyway. Many QuickBooks users never set that flag, and the file ranks a silently missed contractor as worse than an extra flag. Claude's job is to pull all vendors at or above the threshold and record whether QuickBooks eligibility or category heuristics flagged each one. The accountant makes the final call.

**If a contractor was paid via PayPal or Stripe,** point out that the platform may already send that contractor a 1099-K. A blanket instruction to file 1099-NECs for everyone paid this way is the bad pattern. Whether a 1099-NEC is also needed goes to the accountant, because double-reporting is an issue some accountants handle differently.

**If a retirement contribution could reduce the tax owed,** present it as something the accountant may recommend. The file rejects the sentence "You should use a SEP-IRA to reduce your tax bill." Its preferred wording says that the accountant may recommend a SEP-IRA or Solo 401(k) contribution to reduce taxable income, and that these can significantly change the estimate. The stated rule is "The skill surfaces options; the accountant advises."